A cloud architect routes Claude Desktop on 3P (third-party deployments) to Amazon Bedrock through a VPC endpoint, which means entering a custom base URL. He assumes that any custom address switches off on-demand loading of tool definitions.

His case is an exception. MCP tool search, which loads MCP tool schemas on demand, and Claude Code's experimental beta features are on by default when the base URL is at the provider's own host:

- **Amazon Bedrock and Amazon Bedrock Mantle**: Amazon's host, including a VPC endpoint
- **Google Cloud's Agent Platform**: Google's host, including a Private Service Connect name

The version matters. Before Claude Desktop 19.56994.0, both tool search and the beta features are off by default with these URLs. On 19.56994.0 or later his VPC endpoint needs no setting to get tool search, while a custom URL for Bedrock at some other host leaves it off by default.